Priya has rewritten her grant proposal four times and can no longer see its weak spots. Her usual fix is to corner a colleague over lunch, but everyone is busy this week. She also has a table of survey results that she hasn't yet managed to interpret.

What she needs is a back-and-forth discussion, and Anthropic's Claude is suited to that: it serves as a thinking partner in conversation. Three uses stand out, namely working through a problem, pressure-testing a draft, and making sense of a dataset. Priya can bring her proposal into a conversation with Claude and ask where the argument is thin, then talk through what the survey numbers show. Claude Academy (academy.claude.com) offers free learning material on Claude for anyone who wants to go deeper.